Logging what the Claude API returned from inside Anthropic PHP SDK middleware means reading the response body, and the SDK must still be able to decode that body later. For a streaming response, do not read it at all, because a streaming body can't be rewound and has to pass through untouched. For other responses, restore what you consumed: rewind the body, or hand back a response with a fresh one through `$response->withBody(...)`.

```php
// $newBody holds the content that the middleware read
return $response->withBody($newBody);
```